**Q: Quickest way to get a script on my desktop authenticated to the Claude API? Step by step, please, I'm new.**

There are two steps. First, install `ant`, the Claude command-line tool. On macOS, Linux, or WSL, this script does it:

```bash
curl -fsSL https://platform.claude.com/install/ant.sh | sh
```

Second, sign in:

```bash
ant auth login
```

A browser window opens for the sign-in. Once you finish, the CLI keeps a short-lived access token on that computer. The token is scoped to a single workspace, the one you selected, and requests made with it act as you. This method, called CLI sign-in, is meant for your own computer while you work, and it involves no API key.